**Does `server_timeout` mean Claude ran out of tokens? The answer looks shorter than expected.**

Token limits have their own stop reasons, `max_tokens` and `model_context_window_exceeded`. In the Claude Messages API, `stop_reason: "server_timeout"` says that the API ended the request at or before its server timeout. It appears only on requests that enable Resumable Messages, a beta in which one turn can span several requests, so other requests never receive it.

As for the length, `content` in such a response holds only the complete blocks. Handle it as a truncated response rather than a finished answer. To see whether the turn can be picked up again, look at `stop_details.resumption`: a `type` of `available` means that you can resume with the token in that object.